**Why the text on a screen counts as design**

A dentist reviewing a mockup of her clinic's appointment page finds a poetic tagline over every section. The lines sound pleasant, but patients still have to hunt for where to book.

Anthropic's frontend-design skill, kept in the claude-plugins-official repository, takes a firm position on words. According to the skill, they appear in a design for one reason: to make it easier to understand and use. It calls them "design content, not decoration."

The practical instruction that follows is that Claude should bring the same intentionality and minimalism to copywriting that it would bring to spacing and color. On the clinic page, each line of text would be weighed the way a margin or a hue is weighed, and a tagline that does not help a patient understand or use the page has no reason to stay.